**Model Context Protocol in Claude Managed Agents**

The Model Context Protocol (MCP) is the standardized protocol behind the MCP connector of Claude Managed Agents, a beta feature. Through the connector, an agent gains access to external tools, data sources, and services that live on remote MCP servers. Each server is identified by an endpoint URL, for example `https://api.githubcopilot.com/mcp/`. Amazon Bedrock identifies servers another way, since AgentCore Gateways replace server URLs on that platform.